**Avoiding conflicting numbers across dashboards**

To keep teams from building or working on dashboards whose data conflicts, a company's data team can mark the queries that everyone should use as the definitions of its metrics. A chart that draws on such a metric displays a "certified" badge to show its status. Anthropic offers this in Claude Data as certified queries, a feature that was in beta as of November 10, 2026.